A developer who wants to read the rules for interactive user interfaces over the Model Context Protocol (MCP) opens the GitHub repository `modelcontextprotocol/ext-apps` and goes to its `specification` folder. The document there is the MCP Apps extension specification, which the MCP Apps Working Group looks after along with related proposals known as SEPs. The areas it covers, such as app lifecycle and the security model, sit under one namespace, `io.modelcontextprotocol/ui`.